**Q: When a worker gets cut off during `/math-proof:siege`, is its half-written answer thrown away, or does the replacement just carry on from it?**

Neither exactly. If the latest run of the bookkeeping script's `answers` command for that wave reported the query as "partial", the math-proof siege skill adds a paragraph to the new worker's prompt. It points to the unfinished answer at DIR/{Q}.partial.md, where DIR is the run directory and {Q} the query file stem. The worker reads it after the task file and is told to "use whatever in it you can check yourself, trust none of it as established". It must then write its own complete answer to DIR/{Q}.answer.md, ending with the line `=== END OF ANSWER {Q} ===`.